A ticket titled "Upgrade to JDK 25 for Claude" appears on the board of a campsite reservation team whose servers run an earlier JDK. Its author saw a bare `void main()` and `IO.println()` in Anthropic's examples and took them for prerequisites.

The ticket can be closed. Those examples are written as JDK 25 compact source files, while the Anthropic Java SDK itself supports Java 8 and later with identical API calls. Two edits adapt an example: `IO.println(...)` becomes `System.out.println(...)`, and the body moves into `public static void main(String[] args)` inside a class. With the imports left out, the result is:

```java
public class Main {
    public static void main(String[] args) {
        AnthropicClient client = AnthropicOkHttpClient.fromEnv();

        MessageCreateParams params = MessageCreateParams.builder()
            .maxTokens(1024L)
            .addUserMessage("Hello, Claude")
            .model(Model.CLAUDE_OPUS_5_6)
            .build();

        Message message = client.messages().create(params);

        message.content().forEach(contentBlock ->
            contentBlock.text().ifPresent(textBlock -> System.out.println(textBlock.text())));
    }
}
```